**`fallback_message` in `usage.iterations`**

A `fallback_message` entry in `usage.iterations` is the signal that a fallback model served a response from the Claude API's beta Messages API (`POST /v1/messages`). Applications should test for that entry instead of scanning `content` for a `fallback` block. The `fallback` content block answers a narrower question: it appears only where a preceding model actually ran in this turn and declined, so its absence does not establish which model produced the response.